The `span.model_request_end` event is the cleanup point for live previews in Claude Managed Agents event deltas (beta). A preview is normally reconciled, meaning replaced, by its buffered event. Any preview still unreconciled when this span event arrives should be closed, since it will receive no further deltas. The event is dependable for this job because it still arrives when a turn errors or is interrupted, cases in which the buffered event might never come.